Action words are among the things an AI assistant can retrieve from Cucumber Studio, and three tools exist for them. One is `cucumberstudio_list_action_words`, another is `cucumberstudio_get_action_word`, and the third is `cucumberstudio_find_action_words_by_tags`. They are provided by the Model Context Protocol server that the Claude plugin marketplace lists under the name Cucumber Studio MCP.